**We set a custom `ANTHROPIC_BASE_URL` so Claude Code goes through our proxy. How do I stop its operational telemetry, and does our key encrypt it in the meantime?**

Set the `DISABLE_TELEMETRY` environment variable to `1`:

```bash
export DISABLE_TELEMETRY=1
```

Until you do, your key doesn't cover that telemetry. When Claude Code connects through an LLM gateway or proxy, which is what a custom `ANTHROPIC_BASE_URL` indicates, customer-managed encryption keys (CMEK) on Claude Platform do not apply to Claude Code's operational telemetry. It falls under Anthropic's key instead. Set the variable in the environments where Claude Code runs through your proxy.